The Claude Ultra plan includes monthly credits for the Claude API. These monthly API credits are among the plan's key benefits, alongside access to Claude Code and 10 times the Pro plan's usage every week. Ultra is a paid plan for individual consumers and was formerly called Max 20x.